Priya, who builds a crossword-puzzle app, has a habit: she never looks up a colleague or project by name on her phone. She waits until she's at her laptop's browser, assuming that the web version handles what she types differently.

The habit makes no difference. In Claude Enterprise, search boxes that find items such as members, projects, or artifacts by name send the typed text in the request URL, and they do so on the web and in the apps alike.

Her organization uses a customer-managed encryption key (CMEK), which encrypts data such as chat content and project attachments with a key the organization owns. Text in a request URL might be recorded in logs outside that key. When Priya types "cryptic generator" to find a project, the phrase goes in the URL whichever device she picks, so CMEK might not cover the logs that record it.